Four principles guide Claude once test cases have run and the user has reviewed the results. First, it generalizes from the feedback. Second, it keeps the prompt lean. Third, it explains the why behind instructions. Fourth, it looks for work repeated across test cases. They apply to the stage of making a skill better, which is described as "the heart of the loop" in skill-creator, the skill for creating and iteratively improving skills in Anthropic's claude-plugins-official GitHub repository.